To share a Claude Code conversation, a user can export it quickly with a slash command that version 1.0.44 introduced, `/export`. To move to a different conversation while staying inside Claude Code, there is an older command from version 1.0.27, `/resume`. Both commands are recorded in Anthropic's changelog for its terminal coding tool.